Wanting all configuration in one place, a developer on a procurement agent pasted the secret that protects saved credentials into the server's YAML file. Now the server won't start.

On a self-hosted Claude Managed Agents server with `store.backend: postgres`, `store.credentials_encryption_key` is environment only, which means the server refuses to start if the setting appears in the file. The fix is to remove it from the YAML and supply it as `CMA_STORE__CREDENTIALS_ENCRYPTION_KEY`. The value is 32 random bytes in base64, and it encrypts stored credentials in the database.

The Docker Compose and Kubernetes installs set this key already. Dropping it altogether also blocks startup, unless `store.allow_unencrypted_credentials` is `true`. The key should not be casually replaced, because losing or overwriting the only copy loses the credentials that it encrypted.